**Chat, commands and cloud recording in the Zoom Video SDK for Web**

Messages and files go through `send(message)`, `sendToUser(userId, message)`, `sendFile(file, receiverId)` and `downloadFile(fileUrl, ...)`, the methods of the `ChatClient` from `client.getChatClient()`. Command text uses `send(text)` or `sendToUser(userId, text)`; the getter is `client.getCommandClient()`, though the type it returns is named `CommandChannel`. Cloud recording is started, stopped, paused and resumed on the `RecordingClient` from `client.getRecordingClient()`. These paths come from the Zoom plugin's navigation guide, where `client` is the `VideoClient` singleton.

```js
client.getCommandClient().sendToUser(userId, text);
const recordingClient = client.getRecordingClient();
recordingClient.startCloudRecording();
recordingClient.pauseCloudRecording();
recordingClient.resumeCloudRecording();
recordingClient.stopCloudRecording();
```